An agent's Keycloak user, in a realm that accepts workload authorization grants from self-hosted Claude Managed Agents, is deliberately minimal. It belongs to no group. Its **Role mapping** tab holds the roles for that agent's scopes and no others, apart from the `default-roles-` role that Keycloak adds by itself, which is allowed to stay. The administrator gets each agent's ID and scopes from the deployment's operator and creates one such user for every existing agent and every existing subagent.